# Design note: traffic that skips the self-hosted Agent Proxy under the runner egress rule

The runner egress rule restricts outbound traffic from Claude Code self-hosted runners. Three sources of traffic skip the self-hosted Agent Proxy, and a deployment has to plan for each of them.

**The orchestrator and its `spawn-runner` hook.** Both need direct access to the Anthropic API. Place them on a machine without sessions, or in Kubernetes in a namespace without runners, and keep them outside what the egress rule selects.

**Runners that register directly with Anthropic.** For these, also allow the Anthropic API's inbound addresses on port 443 and add a hosts entry for `api.anthropic.com`. On Kubernetes, apply the `claude-runner-direct-api` policy and give those runners its `direct-api` label. This opening has a cost: while direct access exists, sessions can reach the Anthropic API without the proxy. For that reason, runners should keep registering through the proxy where possible.

**Calls made as the runner's user.** Lifecycle hooks' own network calls, SSH clones, and pushes that the runner makes with your own git credentials all run as the runner's user, so the egress rule blocks them. Opening a host makes them work, but that host is then open to sessions too.

One kind of git traffic differs from the rest. Fetches from Anthropic-managed git at the Anthropic API can go through the proxy, unless the runner registers directly.

| Source | Plan |
| :- | :- |
| Orchestrator and hook | Separate machine or namespace, direct API access |
| Directly registered runner | Port 443, hosts entry, policy and label in Kubernetes |
| Hooks, SSH clones, own-credential pushes | Blocked; any opened host is shared with sessions |